A developer who wants a first request to Claude through AWS to succeed should check several things beforehand. Is the AWS account active and subscribed to the service? Has the AWS CLI been installed and set up? Was the one-time step of turning on outbound web identity federation done for the account? Is the workspace ID at hand, and does the caller hold the necessary IAM permissions? These checks make up the list of requirements for API calls on Claude Platform on AWS.